An in-house contracts manager hears from a colleague at another organization that the same plugin keeps asking which engagement a document belongs to, and wonders why it never asks her.

The difference is one setting. The nda-review skill in Anthropic's `commercial-legal` plugin tells Claude to check `## Matter workspaces` in the practice-level CLAUDE.md. When `Enabled` is `✗`, the default for in-house users, skills use practice-level context and the matter machinery stays invisible.

Her colleague has workspaces enabled. In that case, if there is no active matter, the skill has Claude ask: "Which matter is this for? Run `/commercial-legal:matter-workspace switch <slug>` or say `practice-level`." The colleague either switches to a specific matter by its slug or answers `practice-level`.